# Checklist before creating a key with `read:org_audit`

Run through these questions before adding the audit scope, `read:org_audit`, to an Enterprise Admin API key for Claude Enterprise. A scope is a permission that the key holds.

1. **Are you the primary owner?** No other role can create a key with this scope.

2. **Is the job a security audit that only reads?** That is the purpose of `read:org_audit`. It is read-only, so any change needs a different scope.

3. **Do you know what it opens?** It calls all read endpoints of Admin API user management, all read endpoints of the Compliance API, and all Plugins API `GET` endpoints, along with some beta endpoints. In an organization where the Compliance API is enabled, that includes members' chats, files, projects, artifacts, and session transcripts.

4. **Which organizations must the key reach?** A parent organization can hold several linked organizations. Most scopes stop at the organization where the key is created, while Compliance API scopes, the group scopes (`read:rbac_groups` and `write:rbac_groups`), and the audit scope can reach further. For the audit scope, a new key still reaches only the organization you create it in.

5. **Does each organization have Plugins API access?** A `read:org_audit` key that reaches all linked organizations reads every one's Compliance API. It reads the Plugins API only for the linked organizations that have access to that API.

6. **Do you need to know who made a Security posture attestation?** `read:org_audit` shows this where the endpoint returns it for the organization. A key holding both `read:compliance_user_data` and `read:compliance_org_data` sees it under the same condition; those two scopes work only while the Compliance API is on.